**The `spatial_deconvolution.md` reference file**

`references/spatial_deconvolution.md` is a reference file in the scvi-tools skill of Anthropic's bio-research plugin, which is kept in the GitHub repository anthropics/knowledge-work-plugins. Titled "Spatial Transcriptomics Analysis", it covers the analysis of spatial gene expression data with scvi-tools methods. Two methods organize the file. Part 1 is about DestVI, used for deconvolution, meaning the estimation of cell type proportions at each spot. Part 2 is about resolVI, used for building spatial models of gene expression.